The "Break map" is a part of `PLAN.md` that Anthropic's single-agent-loop-kit has the agent read before folding a subagent, looking at the rows this kind of change can cause. If a chain or a break touched by the change has no eval task, the agent stops and says so. The two gaps are handled differently: a chain must get its task before the change goes ahead, whereas a gap in the break map is left for the person to decide.